Developers sometimes report that Claude Code asks permission for a tool even though a company plugin's skill or command pre-approves it in the `allowed-tools` frontmatter field. This can happen when the organization has turned on `allowManagedPermissionRulesOnly`. To have the pre-approvals honored for plugins in your own marketplace while keeping that setting on, the marketplace can be made exempt. The way to exempt it is to declare it in managed settings under `extraKnownMarketplaces`.